Postponed decisions, slow translations and deliberately reproduced defects in the TypeScript port of toml 0.10.2 are all meant to be findable with grep. Each translated file closes by reporting a confidence level and a TODO count in the form `// PORT STATUS: confidence=<high|medium|low> todos=<N>`. Within files, a deferred decision is tagged `TODO(port):`, known slowness `PERF(port):`, and, since amendment A2, a reproduced defect `BUG(port): <repro>`. The first two markers and the status line form the "Escape hatch" section of `examples/run1-toml/RULEBOOK.md` in anthropics/code-migration-kit-with-claude-code.